Two headers in the Zoom Video SDK for Windows cover message interfaces, and neither takes the `helpers/` path that helper headers need. The contrast shows with chat, where the helper header is included from `helpers/` and the message header is not. In the Windows API reference of the partner-built Zoom plugin, the pair is `zoom_video_sdk_session_info_interface.h` and `zoom_video_sdk_chat_message_interface.h`.

```cpp
#include "helpers/zoom_video_sdk_chat_helper_interface.h"
#include "zoom_video_sdk_chat_message_interface.h"
#include "zoom_video_sdk_session_info_interface.h"
```